**Is there anything in the Claude marketplace for Indian trains? I travel a lot and keep switching apps.**

Yes, there is a plugin called RailCore, made by a developer of the same name, RailCore. It brings live Indian Railways answers into Claude. According to its marketplace listing, those answers cover train running status, station boards, the trains that run between two stations, seats, fares, coach position and PNR status. A PNR is the booking record that identifies a passenger's reservation. Beyond one-off lookups, RailCore also offers saved trips and alerts, so a journey can be kept and followed rather than only checked once.